A field-inspection app for wind turbines uploads technicians' notes to a Python service that calls Claude. The developer wants a failed connection attempt to be abandoned in a couple of seconds, yet a single short limit for everything is too blunt for sending and receiving data.

The Anthropic Python SDK for the Claude API accepts more than a plain number as `timeout`. For granular control, it takes an `anthropic.Timeout` object:

```python
import anthropic

client = anthropic.Anthropic(
    timeout=anthropic.Timeout(60.0, read=5.0, write=10.0, connect=2.0),
)
```

The object takes a first value, here 60.0, plus separate `read`, `write` and `connect` values, so connecting gets 2.0 while writing gets 10.0. Since version 1.0 of the SDK, `anthropic.Timeout` is `httpx2.Timeout`. A timeout object from the `httpx` package is not a substitute, since it is rejected or fails at request time.